A genealogy site's developer names the agent's functions with short verbs: `read` for opening a parish record and `edit` for correcting one. The agent definition is rejected with a 400.

The cause is a naming rule for custom tools in Claude Managed Agents, the tools that your own application runs. A custom tool's name can't match a built-in agent tool's name. The built-in tools of `agent_toolset_20260401` are `bash`, `read`, `write`, `edit`, `glob`, `grep`, `web_fetch` and `web_search`, so both of the developer's names collide. Two prefixes are also off limits: a name that starts with `mcp__` or `ant__` returns a 400 as well.

Renaming the tools to something like `open_parish_record` and `correct_parish_record` avoids both the built-in names and the two prefixes.